A sports dietitian, Oskar, has put his best meal plan into a Claude prompt as a model answer. He wonders whether it is clear what matters about it: the exact quantities and the fit with the athlete's goals, not the particular choice of oatmeal.

For even better results, an example in a Claude prompt can be followed by a brief explanation of why it is ideal. The explanation goes after the sample output, right after the closing `</ideal_output>` tag that ends the example answer:

```
</ideal_output>
This meal plan is well-structured, provides detailed information on food choices and quantities, and aligns with the athlete's goals and restrictions.
```

That sentence reinforces the specific qualities that make the output valuable. Including such reasoning is worthwhile whenever possible.